**Q: So I was hiring with the Small Business plugin, and the job post came as a page like I wanted, but the offer letter came as a file. Is that a special exception?**

It is the plugin's general override rule being applied rather than an exception to it. In the `job-post-builder` skill of Anthropic's Small Business plugin, the job post and the interview guide follow the owner's document format preference, because both are typically pasted or read, not filed.

The offer letter stays a real file by default because Phase 6 of the skill routes it to DocuSign, and e-signature routing needs an actual document to attach. Under the override rule, a format preference removes only courtesy copies and never a file that an external mechanism requires.